**Porting note: translating a Helm CA switch to Docker Compose for Claude Enterprise MCP tunnels**

A team that runs MCP tunnels for Claude Enterprise on both Kubernetes and Linux hosts needs two versions of the repair that adopts a certificate authority (CA) added by setup. Both use OpenSSL 3. The Helm version extracts, verifies and restarts in one block, and its first command overwrites any `ca.crt` in the current directory:

```bash
kubectl -n mcp-tunnel get secret mcp-tunnel -o jsonpath='{.data.ca\.crt}' | base64 -d > ca.crt
kubectl -n mcp-tunnel get secret mcp-tunnel -o jsonpath='{.data.tls\.crt}' | base64 -d |
  openssl verify -no-CApath -no-CAstore -CAfile ca.crt &&
  kubectl -n mcp-tunnel rollout restart deployment/mcp-tunnel &&
  kubectl -n mcp-tunnel rollout status deployment/mcp-tunnel
```

**Extraction disappears.** Docker Compose holds the CA and server certificate as files in `data/`, so the check on the first host reads them directly:

```bash
sudo openssl verify -no-CApath -no-CAstore -CAfile data/ca.crt data/tls.crt
```

**The stop rule carries over unchanged.** In either version, `OK` means the stored CA signed the stored server certificate. Any other output halts the work with nothing revoked.

**The restart becomes a watch.** Instead of a rollout, Docker Compose operators read the `mcp-proxy` log for `TLS certificate reloaded`, timed after setup ran. They create the proxy and tunnel client containers again only when 2 minutes go by without it.

**A distribution step appears.** A Docker Compose install with added hosts needs the new certificate copied to each one.

**The wait before testing changes its subject.** Even after an Owner confirms that the install's CA fingerprint matches the added CA, the tool call test is held back. Helm waits until no old pod is left. Docker Compose waits until each added host has the new server certificate.